Ingrid has just joined a data team, and a colleague sends her three Claude Code setting names to copy. She doesn't know which file each one belongs in. Every Claude Code setting has a scope that answers this:

- `User` is `~/.claude/settings.json`.
- `Project` is `.claude/settings.json`.
- `Local` is `.claude/settings.local.json`.
- `Managed` is what the organization deploys.
- `Any file` means all four of those.
- `Global config` means `~/.claude.json`, a separate file that holds a short group of keys.

Her first key, `editorMode`, has the scope `Any file`, so she can put it in `~/.claude/settings.json`. The second, `externalEditorContext`, is `Global config` and belongs in `~/.claude.json`. The third, `disableSideloadFlags`, is `Managed`, so it can't go in her own files and her organization has to deploy it.